The Tax or VAT ID option in Claude Team plan signup lets an organization record its tax identification number while creating the plan. Not every organization is offered it. Whether the option appears depends on location, so two companies signing up for a Claude Team plan from different places may see different signup forms, one with the Tax or VAT ID entry and one without it.